**`release` and the `image` values: one loud failure, one silent**

`release` and the image values (`image.tag`, `image.reference`, `image.references`) both need attention in the values files copied for a Kubernetes upgrade of self-hosted Claude Managed Agents to 0.20.0. Every copy needs this top-level line, or `helm upgrade` fails:

```yaml
release: 0.20.0
```

Any image value that a copy sets must point to the new images. If it doesn't, the old images go on running even when Helm reports success.